Hana has built a button that produces a multi-paragraph AI digest, but she has been squeezing the whole text into a short status line. She wants the digest to appear in the conversation as something the assistant said.

In the email-agent demo from anthropics/claude-agent-sdk-demos, buttons like hers are actions, and an action's TypeScript handler can inject generated content into the chat with `context.addAssistantMessage(text)`. The example template for CEO weekly updates posts its AI summary this way. It keeps the `message` of its `ActionResult`, the object a handler returns, to one line, and puts the details in `data`:

```typescript
context.addAssistantMessage(`📊 **CEO Weekly Updates Summary (Last ${weeksBack} weeks)**\n\n${summary}`);

return {
  success: true,
  message: `Summarized ${emails.length} CEO weekly updates from the last ${weeksBack} weeks`,
  data: {
    summary,
    emailCount: emails.length,
    weeksBack
  }
};
```